**Missing GitLab or Gerrit status in the Code tab**

If the Code tab in Claude Desktop no longer reads the status of GitLab merge requests or Gerrit changes, a managed setting may be responsible. Since v4.23118.0, released on 2026-11-05, the key `disableNonessentialServices` has stopped those status reads along with its other effects. GitHub is the exception, so the key does not explain missing status for work hosted there.